Olumide heads design operations and is building a case for an AI coding tool. He needs examples of large repetitive front-end work getting done faster, and of people outside engineering benefiting too.

Anthropic's October 27, 2026 article on Claude Code costs and ROI on Google Cloud gives two customer results that fit. A team at Delivery Hero overhauled a design system across 100 UI components, and Claude Code did in minutes what would normally take a week of an engineer's time. At Shopify, the article reported, engineers built faster with Claude Code, and non-engineers were also building internal tools in minutes instead of days. Anthropic framed the Shopify result as expanding who can build, not just speeding up existing builders. Olumide cites both as Anthropic's reported customer outcomes.